`reseal` is the `cma-server` subcommand that encrypts any unencrypted secrets left in self-hosted Claude Managed Agents. It is needed because a server that has an encryption key can't use unencrypted secrets. During a Docker Compose rollback, run it from the new Compose directory after starting the server there. The script below picks the `linux_amd64` binary on x86_64 and the `linux_arm64` binary on aarch64:

```bash
docker compose up --build -d cma-server
docker compose exec cma-server sh -ec '
  case "$(uname -m)" in x86_64) plat=linux_amd64 ;; aarch64) plat=linux_arm64 ;; esac
  exec "/opt/cma-server/bin/$plat/cma-server" reseal -config /etc/cma-server/config.yaml'
```